An IT administrator at a university lab wants every Claude session to go through the campus proxy. The Claude Desktop on 3P window already does, but session traffic leaves the machines directly, and she is wondering what to change.

That traffic comes from the agent, the Claude Code engine that the app runs for sessions in the Claude and Code tabs. The agent gets whichever proxy the OS or PAC (proxy auto-configuration) script names for the inference endpoint. Two fixes exist. She can adjust the PAC rule for the inference host, or she can pin a proxy with the `egressProxyUrl` key in managed configuration.

After pinning, `main.log` confirms the change at startup with a line like this:

```
[egress-proxy] pinned to fixed proxy at proxy.example.com:8080; OS proxy settings ignored
```

As the line says, a pinned proxy takes the place of the OS settings.